**If server-side checks hold, what can injected text still do?**

*Senior engineer here. Our async tools on Claude Platform verify approvals and use an allowlist of payees. I'd like to drop the output hygiene work as redundant.*

Keep it. Tool output can't get past the checks in your code, but it can influence choices inside them: which approved step Claude takes, which listed value it uses, and when. Planted text could push Claude toward a different payee that is already on your list.

Three practices lower that risk: treating all tool output as untrusted, stating where third-party text came from, and escaping angle brackets in third-party text, except text Claude must see exactly, such as source code it edits. They reduce the risk without removing it.